**`pluginIds`, `PluginIds`, `pluginIDs`, `PluginIDs`: four spellings of one Claude Tag field**

These four names all stand for `plugin_ids`, the field that sets the plugins of a Bundle in the Claude Tag API (beta, Claude Enterprise organizations only). Java writes `pluginIds`, C# writes `PluginIds`, PHP writes `pluginIDs`, and Go writes `PluginIDs`. A Bundle is a package of instructions and access that is attached to Slack channels or workspaces. The Update Bundle Plugins request body accepts this field and nothing else; including any other field returns `400`.

```json
{"plugin_ids": []}
```

This body is valid, and it clears the Bundle's plugins.